"Alert us only when Anthropic chases us" is the whole monitoring plan at a stock photo tagging service. The engineer assigned to it would watch incoming messages and nothing else.

That plan can let a deadline pass in silence. A Safety Case gives the team 7 calendar days to notice it, investigate and respond. A Safety Notice, which is a message from Anthropic, is not a dependable reminder: an open Safety Case that has no file in the organization's Case bucket receives no automatic reminder.

The fit is a job that checks the Safety Cases API, a beta part of the Compliance API, for new Safety Cases on a regular schedule. It lists `/v1/compliance/review/cases`, stores the largest `updated_at` it has read, and sends that value as `updated_at[gte]` next time, so the team can respond promptly.